**Inference hooks signature verification: the two usual bugs**

Signature verification lets an AI security server, the service that answers Inference hooks requests for a Claude Enterprise organization, confirm who signed a request. Most bugs in it come from two details. First, the HMAC has to cover the body exactly as it arrived, before JSON parsing or re-encoding. Second, the secret, meaning the text after `whsec_`, has to go through a standard base64 decoder. The secret and the header's signature both use the standard alphabet, so URL-safe decoding produces the wrong key whenever `+` or `/` is present, as it is most of the time.